After a rebrand, a retail chain's old brand-voice workflow still shows up for every employee who uses Claude. Felix, an organization owner, distributed it last year and now wants it gone.

He removes the provisioned skill from the "Inventory" tab. A provisioned skill is a packaged workflow that an owner distributed to the whole organization, which Claude Team and Enterprise plans support. The steps are:

1. Open **Organization settings > Plugins & skills** and select the "Inventory" tab, which lists all skills provisioned for the organization.
2. Set **Source** to "Your organization" and **Type** to "Skills," or search by name.
3. Click the menu button at the end of the skill's row and select "Remove from library."

Once removed, the skill no longer appears in users' lists in **Customize > Skills**. Only owners can add or remove organization-wide skills.